**`items.scope` on `anthropic_beta_effective_spend_limits`: just user and workspace?**

No, there are seven. In the Anthropic Terraform provider, the read-only `items.scope` attribute of this data source has these nested attributes: `organization`, `organization_service`, `rbac_group`, `seat_tier`, `usage_tier`, `user` and `workspace`.

Several carry an identifier. The `user` scope has `user_id`, the tagged ID of the member the spend limit applies to, and `workspace` has `workspace_id`, the tagged ID of the workspace it applies to. The `organization_service` scope has `service`, `rbac_group` has `rbac_group_id`, and `seat_tier` has `seat_tier`.